**Claude Code: questions and answers on modes, cost and platforms**

**Are fast mode and auto mode the same thing?**
No. Fast mode concerns speed and price, while auto mode concerns which actions are allowed to run.

**What does fast mode do?**
It is a high-speed configuration for select Claude models. Responses arrive with lower latency, and each token costs more.

**Who can use fast mode in Claude Code?**
It can be used on consumption-based plans. Users on subscription plans reach it via usage credits.

**What happens in auto mode?**
Safeguards check higher-risk actions before those actions run, and they block the ones that they flag as risky.

**Has auto mode been tested against prompt injection?**
Prompt injection is an attack in which instructions hidden in material that a model reads try to redirect it. Anthropic says that in independent evaluation, neither it nor external red teams were able to demonstrate a successful attack of this kind against Claude Code in auto mode.

**Does that make auto mode risk-free?**
It does not. Anthropic cautions that auto mode depends on classification systems and that it does not eliminate risk.

**How is Claude Code charged through a Claude Console account?**
With a Console account, Claude Code consumes API tokens, and standard API pricing applies to them.

**Which operating systems are supported?**
There are three: macOS, Linux, and Windows.